The Claude Code Desktop app lets users install and use Claude Code through a graphical interface, so the terminal can be skipped. For macOS and Windows it comes as a download, and coding can start without any command-line setup. Linux follows a different route: there the app is installed with apt.